An agricultural cooperative already buys its Claude access through a cloud platform. A developer adding crop-advisory messages for member farms finds a tutorial that begins with signing in to the Claude Console and generating a secret, and she wonders whether that step applies to her.

It doesn't. The tutorial describes creating a Developer API key, the secret that lets code call Claude. Those Console steps (opening `platform.claude.com/keys/api-keys`, clicking **Create key**, copying the result) are for the Claude API. Anyone who uses Claude through a cloud platform follows that platform's authentication steps instead.

She therefore sets up the crop-advisory service with her cloud platform's own authentication procedure. The Claude Console steps would become relevant if the cooperative had a service calling the Claude API itself.